**Q: Which plans include Claude Code artifacts, and who controls them?**

Artifacts, the interactive pages Claude Code publishes from a session to claude.ai, are available on Pro, Max, Ultra, Team, and Enterprise plans. Control depends on the plan. On Pro, Max, and Ultra, an artifact is private to you until you share it, and no admin management applies. On Team and Enterprise, artifacts are on by default, and an Owner can turn them off for the organization in claude.ai admin settings. The plan is only one of the requirements: the authentication, model provider, organization policy, encryption key, and surface conditions must also be met before Claude can publish.